**Three sample Claude Code mods and the abilities behind them**

Anthropic's sample mods, found in the `claude-code/mods` directory of the `claude-code-playground` repository, each illustrate something a mod can do. A mod is a plugin whose JavaScript or TypeScript handlers run inside Claude Code. The samples come as they are, without support, and run with your permissions.

| Sample | What it does |
|---|---|
| `token-weather` | Draws a forecast of your context window above the prompt |
| `blast-radius` | Holds a risky shell command and shows what it would change |
| `replay-theater` | Adds a `/replay` command |

`token-weather` is about display. Its forecast occupies the area above the prompt, one of the places where a mod can draw its own interface.

`blast-radius` is about intervention. When a command such as `rm -rf` or a force push comes up, the mod holds it and presents its effects, together with one button to proceed and another to cancel.

`replay-theater` is about commands. Typing `/replay` steps through the file edits Claude made in the last turn. A `/command` added by a mod runs the mod's function immediately. No Claude turn is involved, and the command can run even while Claude is working.

Beyond the samples, there are three ways to get a mod. Some features that ship with Claude Code, such as `/diff`, are mods you already have. You can install one from a marketplace you trust. You can also make one: describe what you want in a Claude Code session and Claude writes it, or write the code yourself.